Subagent delegation and subagent control are the two names under which working with subagents appears in Anthropic's model-specific prompting guides. Subagent delegation is a topic of "Prompting Claude Fable 5.2," which also covers Claude Mythos 5.2. Subagent control is a topic of both "Prompting Claude Opus 5" and "Prompting Claude Opus 4.8." These three guides are the ones whose listed differences mention subagents.